**Q: I'm adding reporting and stock management to our merchant agent from the commerce-agents reference. Am I right that `run_analysis` is optional? And what else gets wired?**

You're right. In the anthropics/commerce-agents reference, the `performance-insights` merchant flow includes `run_analysis` only when `enable_analysis` is set. Its other tools are `get_business_snapshot`, `query_metrics` and `get_campaign_performance`, and it presents with `present_metrics`.

Stock management is the `inventory-operations` flow. It uses `get_inventory_alerts`, `get_order_issues`, `get_pending_changes` and `stage_inventory_action`, and it presents with `present_digest` and `present_change_preview`. You add each flow separately with `/add-commerce-flow`, the commerce-builder plugin's Claude Code command, which takes one flow name at a time.